**Q: What is `signIn` supposed to do in the TypeScript sample for MCP file uploads from Claude, and how do my handlers see the user afterward?**

`signIn` is Express middleware that you write. In Anthropic's sample for the experimental `io.modelcontextprotocol/files` extension, run with `@modelcontextprotocol/server` 2.4.0, it is mounted on the MCP path:

```ts
app.use("/mcp", signIn);
```

It has two jobs. When a request's token is missing, invalid, expired, or issued for another server, it responds with a `401` that names your server's discovery metadata. When the token is valid, it sets `req.auth`. Your server code then reads that value from the handler context as `ctx.http?.authInfo`. Define `signIn` above the sample, since the sample doesn't supply it.